**Q: Writing a listener for the Claude Agent SDK email agent demo. How do I get a typed object back from Claude instead of free text?**

Call `context.callAgent` with a type argument, and pass a `prompt`, a JSON Schema in `schema`, and optionally a `model`. The `context` object is the `ListenerContext` that the demo hands to each listener's handler. The Meeting Request Extractor example uses a TypeScript interface named `MeetingDetails` that mirrors the schema. Here is a shortened version:

```typescript
interface MeetingDetails {
  isMeetingRequest: boolean;
  title?: string;
}

const details = await context.callAgent<MeetingDetails>({
  prompt: `Analyze this email and extract meeting/call details if present:

Subject: ${email.subject}
Body: ${email.body}`,
  schema: {
    type: "object",
    properties: {
      isMeetingRequest: { type: "boolean" },
      title: { type: "string" }
    },
    required: ["isMeetingRequest"]
  },
  model: "sonnet"
});
```

The schema describes the structured response, while the interface gives `details` its type in your code.